A biotech company's policy service crashes with a `KeyError` when it tries to work out which server an action belongs to. The Python developer had assumed that each described tool came with a full set of fields, with blanks filled by `null`.

The service is an AI security server for Inference hooks (Claude Enterprise organizations only), which answers allow or deny to signed requests from Anthropic. In a tool call frame, the request listing Claude's tool calls, every `tool_use` block has a `tool_info` object. Only `type` is on every tool. Fields that don't apply or aren't known are left out, never `null`, so the object can be just `{"type": "client"}`.

```python
info = block["tool_info"]
kind = info["type"]
origin = info.get("origin")
```

The object says who runs or provides the tool. It doesn't describe what the tool can reach, so her rules shouldn't infer access from it.